A vending-machine operator's restocking assistant loses one capability around the time the company switches to encrypting with its own key. Ordinary requests still succeed, and the developer is about to report an outage.

A quicker check comes first. Customer-managed encryption keys (CMEK) turn off some features, so a feature that stopped working might be one of them. The affected features are listed separately for Claude Platform and for Claude Enterprise, and he should read the list for the product his organization uses to see whether the missing capability appears there.

If the feature isn't on the list, and the symptom doesn't match a known CMEK cause such as the errors `cmek_key_disabled`, `cmek_key_network_blocked` or `cmek_key_unreachable`, the people to contact are his Anthropic account team.